A research preview MCP tunnel in claude.ai can be identified from its tunnel page, which shows a **Beta** badge, shows **Beta token**, or has no **Connect tokens** section. Anyone with such a tunnel should read the guide titled "Upgrading from research preview" before starting on the Claude Enterprise procedures for credential expiry and renewal. A leaked credential still gets handled ahead of that reading.